`running` and `requires_action` in Claude Managed Agents (beta) describe a session's state during a workflow run, which is the execution of a program the agent wrote to run many agents in session threads. While a run is running, expect the session to keep the status `running`, even at moments when none of its threads is working. The session switches to `idle` with the stop reason `requires_action` when two conditions hold together: no thread is working, and a thread is waiting on your client.